**Q: My script reads `agent_id` from Claude Code Agent results and expects `name@team` for in-process teammates. It broke. Where did the address go?**

Read `teammate_id` instead. Claude Code 2.1.290 (October 5, 2026) changed an in-process teammate's `agent_id` in Agent results to hold its agent ID, while the `name@team` address stayed in `teammate_id`.

If you also use TeammateIdle hooks, a second change in that release affects you: they stopped firing from the teammate's subagents or forks. Any logic that counted on those extra firings needs adjusting along with the field name.